**Forum thread: "Bedrock supports this, so why does the model version matter?"**

**Question.** We run a support bot on AWS and want keep-tail compaction, where Claude summarizes the early conversation and the last turns are sent verbatim after the summary. A colleague says it works on Bedrock with Claude Mythos 5. Another says it works on Bedrock with Claude Sonnet 5.6. Who is right?

**Accepted answer.** Both are, but they mean different listings. The feature is in beta on "Amazon Bedrock" and on "Amazon Bedrock (bedrock-runtime)", and the supported models are not identical.

Mythos 5 shows up only under plain Amazon Bedrock. Sonnet 5.6 shows up only under bedrock-runtime, along with five more that the plain listing does not have: Fable 5.2, Mythos 5.2, Opus 5.6, Opus 4.6 and Sonnet 4.6. Mythos 5.1 is the one Mythos version on both.

If you choose bedrock-runtime, you call the InvokeModel API and put the required beta, `compact-2026-09-04`, in the request body.

**Follow-up.** What about Claude Platform on AWS?

**Reply.** That is a third list, also beta. It matches the Claude API for four families: Fable 5.2, 5.1 and 5; Opus 5.6, 5.5, 5, 4.8, 4.7 and 4.6; Sonnet 5.6, 5.5, 5 and 4.6; and Haiku 5.5. Sonnet 5.6 is therefore covered. Mythos is not, in any version, which is also true of Microsoft Foundry (hosted on Azure). Should you need Mythos 5.2, 5.1 and 5 together outside the Claude API, Google Cloud (Google managed) and Microsoft Foundry (hosted on Anthropic) list all three for this feature.